Two example workflows in the Claude Code Action solutions guide, the external contributor review and the PR review checklist, share one job setup. Both run on `ubuntu-latest` with `contents: read`, `pull-requests: write` and `id-token: write`. Each checks out the code with `actions/checkout@v6` at `fetch-depth: 1` and then runs `anthropics/claude-code-action@v1` with an API key from the `ANTHROPIC_API_KEY` secret.

```yaml
runs-on: ubuntu-latest
permissions:
  contents: read
  pull-requests: write
  id-token: write
steps:
  - uses: actions/checkout@v6
    with:
      fetch-depth: 1

  - uses: anthropics/claude-code-action@v1
    with:
      anthropic_api_key: ${{ secrets.ANTHROPIC_API_KEY }}
```